**Q: I'm new to all this. I keep hearing about Claude Cowork, but what is it actually?**

Claude Cowork is Anthropic's product for handing Claude a task to carry out. You describe the job, and Claude works on it until it is done, moving across your files, your calendar, your email, your messaging app, the web and any other tools that you have connected. Anthropic's suggestion for a first try is to pick something already on your plate, such as a folder, a thread or a half-finished deck, point Claude at it, and describe what the finished result should look like.